# Design note: choosing events and operators for repository automation

**Context.** We are setting up Claude Code cloud scheduled tasks, which are saved prompts that run in the cloud and were formerly called routines. The feature is in research preview, so its behavior and limits may change. Each task gets a GitHub trigger, which requires the Claude GitHub App on the repository.

**Event per job.**

- *Code review* uses Pull request events, which fire when a PR is opened, closed, assigned, labeled, synchronized, or otherwise updated.
- *Release follow-up* uses Release events, which fire when a release is created, published, edited, or deleted.
- *Triage* uses Issue events, which fire when an issue is opened, edited, closed, reopened, labeled, assigned, or otherwise updated.

**Operators for the review task.** A pull request filter is a field paired with an operator, and six operators exist: equals, contains, starts with, is one of, is not one of, and matches regex. Our conventions are:

| Need | Operator |
| :- | :- |
| One exact value | equals |
| A fixed list to include or exclude | is one of, is not one of |
| A prefix | starts with |
| A word anywhere in the text | contains |
| A pattern | matches regex |

**Why `contains` is our default for words.** `matches regex` is applied to the entire field value. With `hotfix` as the pattern, only a title consisting of exactly that word matches. Catching the word anywhere in a title takes `.*hotfix.*`. The `contains` operator does a literal substring match without regex syntax, so there is no `.*` to forget.

**Known gap.** Pull requests from forks never start sessions, and those skipped events aren't listed in the task's **History**. Fork contributions need a human reviewer.